**Q: My JSON parser chokes when I feed it the whole body from the Claude batch results endpoint. Isn't it supposed to return one big JSON array?**

No, it doesn't return an array. The Claude API's Retrieve Message Batch results endpoint, `GET /v1/messages/batches/{message_batch_id}/results`, streams its output as a `.jsonl` file. In that format every line is its own JSON object, and each object holds the result of exactly one request in the Message Batch. Parse the body line by line rather than as a single document. In Python, after saving the stream to a file:

```python
import json

with open("results.jsonl") as f:
    for line in f:
        item = json.loads(line)
        print(item["custom_id"], item["result"]["type"])
```